Capping a reply's length, streaming it, and ending it at a marker such as `END` all work when an OpenAI SDK calls the Claude API. The cap comes from `max_tokens` or `max_completion_tokens`, streaming from `stream` and `stream_options`, and the marker from `stop`, for which every non-whitespace sequence works. One field does need editing for Anthropic's OpenAI SDK compatibility layer: `model` has to name a Claude model, for example `claude-sonnet-4-6`.